**SPIRE OIDC Discovery Provider configuration**

The SPIRE OIDC Discovery Provider serves a trust domain's OIDC discovery document and JSON Web Key Set over HTTPS, which Anthropic reads in `discovery` mode when federating workloads with the Claude API. TLS is terminated either by the provider's built-in ACME support or by a load balancer placed in front of it. The excerpt below names the hostname, connects to SPIRE Server's API socket, and uses ACME.

```text
domains = ["oidc-discovery.prod.example.com"]

server_api {
    address = "unix:///run/spire/sockets/private/api.sock"
}

acme {
    email        = "platform@example.com"
    tos_accepted = true
}
```